An account executive at a small agency owes a hotel client a monthly update. The client always asks whether visits rose or fell, and which pages appear in Google often but rarely get clicked.

Two commands in the Windsor.ai for Web Analytics plugin for Claude match those requests.

```
/traffic-report
```

This shows website traffic by channel for the last 30 days against the 30 days before, measured in sessions, users, engaged sessions and key events.

```
/seo-report
```

This produces an organic search report from Google Search Console, with top queries and pages, movers, and pages with high impressions and low CTR (click-through rate). The executive takes the up-or-down answer from /traffic-report, since it compares two 30-day periods, and takes the list of seen-but-unclicked pages from /seo-report.